**Q: A while ago I replied to a Claude Code background session with the literal text `--bg`, and new sessions kept spawning. What happened, and was it fixed?**

Claude Code v2.1.299 fixed it. Before that release, a prompt or reply of `--bg` or `--background` sent to a background session could be taken for the command-line flag. That could start new background sessions over and over instead of delivering your text.

The release tightened the parsing rules. Claude Code began reading `--bg` and `--background` as the flag only when they appear before any bare `--` separator and outside another flag's value. When the position is ambiguous, it refuses instead of guessing. A background session is a conversation that keeps running without a terminal attached, and you manage these sessions in agent view, which is in research preview.